`inferenceGatewayAuthScheme` is a managed configuration key for Claude Desktop third-party (3P) deployments. Its `"sso"` value was deprecated in v1.12603.1, released on 2026-06-11, and the replacement was to set a different key, `inferenceCredentialKind`, to `"interactive"`. The deprecation did not break anything at that release: configurations that still used `"sso"` kept working, and the app logged a deprecation warning for them.